**Lab exercise: asking Claude about a bird photo and a field manual**

*Aim.* Prepare two kinds of media for the Claude API and learn where each rule about them is written. You need one photograph and one PDF.

*Part A: the photograph.* An image must be in a supported format and within the size limits. Open the Vision page at `https://platform.claude.com/docs/en/build-with-claude/vision.md`, check your file against both, and note what it says about resolution and token cost. The page also has code examples.

*Part B: the manual.* PDFs have a page of their own, `https://platform.claude.com/docs/en/build-with-claude/pdf-support.md`, with handling capabilities, limits and examples. Write down the limits and confirm that your manual meets them.

*Part C: uploading.* The Files API lets you upload a file of a supported type and then reference it in messages. Check that your file's type is supported. The API also covers download and expiration, the latter through `expires_in_seconds`. If a sample that you found elsewhere mentions `files-api-2025-04-14`, follow the documented migration steps before reusing it.

*Part D: tokens.* Try the token counting API using the examples at `https://platform.claude.com/docs/en/build-with-claude/token-counting.md`. Then send a message and read the `usage` object in the response, finding the cache and thinking token counts that it includes.

*Part E: the response.* Documentation URLs ending in `.md` return Markdown, so fetch the Create a Message reference from a terminal:

```bash
curl https://platform.claude.com/docs/en/api/messages/create.md
```

Use it to label every field in your response, to explain the stop reason that you received, and to list the streaming event types.